**Briefing for Organization Admins: Controls on Atlassian's Rovo MCP Server**

*Subject.* The Atlassian connector for Claude is Atlassian's Rovo MCP Server. According to its Claude marketplace listing, it gives secure, permission-aware access to Jira, Confluence, Loom, Bitbucket and more, and it handles summarization, creation and multi-step actions.

*Whose access applies.* Each action runs with the existing Atlassian permissions of the person using Claude.

*What the admin decides.* The availability of read, write and delete operations is set in the organization admin's Rovo MCP server settings. Two groups of tools start switched off: Jira delete tools and Jira project-administration tools. They stay off unless the organization admin enables them.

*What is recorded.* Every tool call made through the server goes into the organization's audit log.

*General tools in the listing.* Apart from the tools tied to a particular app, the listing names six general ones:

- `atlassianUserInfo`
- `getAccessibleAtlassianResources`
- `discover`
- `executeRead`
- `executeWrite`
- `executeDestructive`

*How the controls combine.* Two separate limits shape what happens through the connector. One belongs to the individual, whose Atlassian permissions govern every action. The other belongs to the organization, whose admin settings determine which read, write and delete operations exist for use at all. The audit log sits alongside both limits as the record of each call that Claude makes through the server.